**Decision guide: which declines lead to fallback on the Claude API?**

Fallback means getting an answer from another model after a request is declined. The Claude API can turn a request down in four ways, and just one of them triggers it. Identify the kind from the HTTP status and the stop reason.

1. **Status 200 with `stop_reason: "refusal"`.** A safety classifier declined. This is the kind that triggers fallback. One limit applies: server-side fallback does not retry a classifier refusal whose category is excluded.
2. **Status 200 with ordinary text that declines.** The model said no in its own words. Fallback does not run.
3. **Status 400 from input or copyright validation.** The request was rejected, and no fallback follows.
4. **Status 429, 529 or 500.** These are rate limit, overload and server errors. None of them starts a fallback.

For the first case, an application has two ways to move on:

- **Change the conversation.** Remove the declined turn, rephrase it, or clear the history.
- **Change the model.** Send the request to one of the fallback models, and keep the conversation on whichever model answered.

The refusal's `category`, found in `stop_details`, can narrow the choice. For `general_harms` and `reasoning_extraction`, changing the conversation is the sole option, and switching models is not a remedy.

Two moves usually fail: repeating the identical request to the same model, and appending new turns while the declined turn remains in the history. Each tends to return another refusal.